`{"type": "redacted"}` can appear in the message content of agent events in Claude Managed Agents (beta). It stands in for content that Anthropic model policy withheld. The whole block looks like this:

```json
{"type": "redacted"}
```

No other fields accompany `type`, so there is no text or explanation to read from it. Only content that the platform emits contains these blocks, and a user event that includes one is rejected with a 400 error.